**Q: Which tools in the Nansen plugin for Claude use API credits? Exact names, please.**

The Nansen plugin's 13 data tools use Nansen API credits, and all of them are read-only. Their names are:

- `address_counterparties`
- `address_portfolio`
- `address_related_addresses`
- `general_search`
- `smart_traders_and_funds_token_balances`
- `token_current_top_holders`
- `token_discovery_screener`
- `token_info`
- `token_ohlcv`
- `token_quant_scores`
- `token_recent_flows_summary`
- `token_who_bought_sold`
- `wallet_pnl_summary`

Three of the names begin with `address_` and seven begin with `token_`. The remaining three are `general_search`, `smart_traders_and_funds_token_balances` and `wallet_pnl_summary`. The plugin, which is listed in the Claude marketplace, also has three feedback tools that are free and are not part of this list. Using the plugin requires signing in with a Nansen account.